Beatriz wants each run of her saved dependency-report script stamped with the current time. She added `Date.now()` near the top, and now the script throws at that line.

Claude Code does this deliberately inside a dynamic workflow, the JavaScript script that orchestrates subagents. Three calls throw there: `Date.now()`, `Math.random()`, and `new Date()` with no argument. The purpose is repeatability, so that a relaunched run issues the same `agent()` calls, each of which spawns one subagent.

The supported route is to supply the timestamp from outside through `args`, the global that carries input into a saved workflow. For a workflow named `dependency-report`, she could run:

```text
/dependency-report ["2026-03-01T09:00:00Z"]
```

The script reads the value from the `args` array instead of asking the clock. Should she leave the input off, `args` is `undefined` in the script.